# Glossary: inference terms for self-hosted Claude Managed Agents

**Inference provider.** The destination of the server's model calls. Choose it with `inference.provider` in the YAML settings file or with `CMA_INFERENCE__PROVIDER`. The five accepted values are `anthropic`, `bedrock`, `vertex`, `foundry`, and `gateway`, and a server that isn't told otherwise uses `anthropic`.

**Model ID prefix.** Text that the server places before each model ID, set in `inference.model_id_prefix` (`CMA_INFERENCE__MODEL_ID_PREFIX`). Only `bedrock` has it.

**Model ID override.** An entry in the `inference.model_id_overrides` map, pairing one model ID with the exact ID that the provider expects. Overrides work with `bedrock`, `vertex`, and `foundry` only. On `foundry`, the right-hand side of an entry is a deployment name.

**Server-side fallback.** Something that model calls ask for when `inference.model_fallback` (`CMA_INFERENCE__MODEL_FALLBACK`) is `true`, which is its default. It applies to the `anthropic` provider alone. Each such call includes a `fallbacks` field and the header `anthropic-beta: server-side-fallback-2026-07-01`. A proxy named in `ANTHROPIC_BASE_URL` might reject either one, and when it answers `400` or `422`, the server sends the call again without them.

**Thinking binding.** The way the server returns a model's earlier thinking with each call so that the model keeps its reasoning. With `inference.thinking_binding` (`CMA_INFERENCE__THINKING_BINDING`) on, calls include the `thinking.block_binding` field and the `thinking-binding-controls-2026-08-01` beta. It works with `anthropic`, with `bedrock`, and with `gateway` when the gateway's format is `anthropic-messages`. When it is off, or the provider doesn't offer it, models that omit thinking text by default lose their earlier reasoning, and no error reports the loss.